Slide layouts in a pitch deck vary with content and template design, but some building blocks recur. Titles and subtitles go in a header section, content boxes carry label sidebars, structured data goes in tables, charts represent data visually, and a footnote bar runs along the bottom of the slide. How these are arranged should be taken from the template provided. This list comes from `formatting-standards.md` in the pitch-deck skill of Anthropic's Pitch Agent plugin (repository anthropics/financial-services).